Archiving a session is the step that keeps its agent from starting another workflow run on a self-hosted Claude Managed Agents server. Workflow runs are background executions of agent-written scripts under dynamic workflows (beta). Ending them with `end-run` leaves the session's agent able to begin a new one. Save any files that you need first, and then archive the session.